An A/B test was under way at a company that makes a music-theory homework grader. Half the requests let Claude reason before grading and half didn't. In the write-up, the developer stated that both groups gave the model exactly the same instructions, since the app's code sent identical prompts.

That sentence needs a correction. The reasoning feature is thinking, and while thinking is active on a request, the Claude API adds a system prompt that supports it. The addition comes from the API itself, so it isn't among the prompts in the grader's codebase.

The write-up should record that the thinking group carried this added system prompt on top of what the app sent. For the cost side of the comparison, each response's `usage` object supplies the counts: `input_tokens`, `output_tokens`, and the `thinking_tokens` value inside `output_tokens_details`.